**Does rejecting a tool call kill the session?**

*I'm nervous about clicking deny. The agent has been working for a while in Claude Managed Agents, and I don't want to lose the run over one bad step.*

Denying ends that call, not the session. In Claude Managed Agents (beta), a `user.tool_confirmation` event with `"result": "deny"` keeps the tool from running. The agent gets a tool result saying the call was rejected, and that result includes whatever you wrote in `deny_message`:

```json
{
  "type": "user.tool_confirmation",
  "tool_use_id": "sevt_011CZkZcNqT9bT4Xuw6Zr3Mo",
  "result": "deny",
  "deny_message": "Do not create issues in the production project. Use the staging project."
}
```

Once you have resolved all blocking calls, whether by allowing or denying them, the session continues. Use the message to tell the agent what to do instead.